A finance professor is preparing a valuation exercise in which students will work with Claude, and she worries that the numbers feeding their calculations might be made up. An AI model's invented but plausible-sounding content is called a hallucination. Browsing the Claude marketplace, she finds that the listing for Daloopa, a financial data connector, speaks to this worry directly. It says that Daloopa provides "a zero-hallucination foundation for any quantitative financial analysis in Claude."

That phrase is a claim made by Daloopa's listing. It follows the listing's account of how the data is supplied: the figures are sourced from SEC filings, investor presentations and any public financial documents, and hyperlinks to the source document overlay each data point. Students could use those links to compare a figure with the document it came from.